# Pull request template: changing the wrapped tool list

Copy this template into any pull request that alters which MCP tools our agent sees. Context for reviewers: we use Claude Managed Agents (beta) with a self-hosted sandbox, where a Go SDK `EnvironmentWorker` is the MCP client for our internal servers and each server tool is declared on the agent as a custom tool.

**1. Why does the agent need this tool?**
State the task. We declare only tools that we intend the agent to use, because each declaration puts more untrusted text into the model's context. "The server offers it" is not a reason.

**2. Is the name legal?**
- It uses letters, digits, underscores, and hyphens only. `invoice.void` and `void invoice` both need renaming.
- It is between 1 and 128 characters.
- It does not begin with `mcp__` or `ant__`, which are reserved.

**3. Does another wrapped server use the same name?**
If billing and inventory both expose `export`, define the wrapper by hand under a prefixed name such as `billing_export`, and have it call the server's original `export`. Link that code here.

**4. Was the schema generated?**
When a generator such as Pydantic has moved parts of the schema into `$defs`, inline them before the tool is declared. Paste the final `input_schema`.

**5. What is the rollout?**
Two actions are required, in this order:
1. Declare the changed tools again. Say whether this happens on the agent or on a session through an agent configuration update. The session route needs the session to be idle.
2. Restart the worker, and name who does it.